**Q: I registered some request headers on our Anthropic OpenTelemetry destination a while ago and forgot one of the values. I can just read it back through the Terraform data source, can't I?**

You can't. The `anthropic_telemetry_destination` data source in Anthropic's Terraform provider exposes `header_names`, a list of strings that holds only the names of the request headers registered on the destination. These are the headers sent with every delivery to its OTLP/HTTP endpoint. The header values are write-only and are never returned. The data source can confirm that a header with a given name is registered, but it can't show what the header is set to.